Detailed rules for stripping a privileged investigation memo down for an audience, along with the templates for the resulting summaries, live in a reference skill called `internal-investigation`. Its Mode 5 is named Audience summary. In the Employment Counsel plugin (`employment-legal`) of Anthropic's claude-for-legal repository, Claude is directed to load that reference skill ahead of any substantive work and then run Mode 5. The direction comes from the `investigation-summary` skill.